**An empty result is a success in the Python MCP weather tutorial**

The text `No active alerts for NY.` comes from a call that succeeded. In the Python Model Context Protocol (MCP) weather server tutorial, which requires SDK 2.4.0 or higher, a state with nothing to report yields a normal `CallToolResult` whose structured `alerts` list has no items. `ToolError` is kept for a failed fetch, where the National Weather Service data is missing or has no `"features"` key. The output model of the `get_alerts` tool documents the empty case in its field description:

```python
class Alerts(BaseModel):
    """Active weather alerts for a US state."""

    alerts: list[Alert] = Field(description="Active alerts, empty if there are none")
```